Marisol runs a small bakery and uses Claude to plan her weekly supply orders. One morning she wants to check an add-on she set up some time ago, but the three separate tabs she remembers are gone. She wonders whether she is looking in the wrong place.

The tabs were merged. Anthropic's Claude changelog announced that one Plugins page replaced the separate Skills, Connectors, and Plugins tabs, so plugins, skills, and connectors are now found on a single page. Marisol doesn't need to remember which of the three kinds her add-on was in order to pick the right tab. She selects Plugins in Claude's sidebar and looks through that one page. The combined page is available on the Free, Pro, Max, and Ultra plans.